**I inherited a handful of cloud accounts in Anthropic's Verification Portal, each stuck on a different status. Which ones need me to click something?**

Open each account from the **Linked accounts** page and act on its status. Two need a click, since those accounts aren't linked yet: choose **Continue verification** for **Waiting for verification**, and **Retry verification** for **Verification failed**.

For **In progress**, just wait. That account is linked, and Anthropic is still sharing your existing user profiles with it.

**Taking longer than expected** also marks a linked account, but the sharing of user profiles has stalled. Contact your account team or Anthropic support if that status persists.